**Removing the guest check doesn't make a shared channel ordinary**

An admin trying to get Claude Tag working normally in a Grid-shared Slack channel can't do it through the guest setting alone. Two outcomes remain after the guest check is gone. Workspaces tied to different Claude organizations lead to the refusal "This channel is shared among several Claude workspaces, so Claude cannot respond here." Workspaces tied to one Claude organization, with **Respond in all channels** on, get replies limited to organization defaults. The value that drops the check is **Full access**, under **How should Claude work in channels with guests**, and choosing it takes an organization Owner.